**How do policy attestations get updated on a Claude API user profile?**

*Can any platform send `policy_attestations`, with keys we make up? And how do I take one back?*

No to both parts of the first question. On the beta Update User Profile endpoint (`POST /v1/user_profiles/{user_profile_id}`), `policy_attestations` needs the `platform-efs-attestation-2026-11-05` beta header, and only platforms Anthropic has approved for this can send it. Keys must be attestation keys Anthropic has published, such as `efs_edc_20261119`; any other key is rejected.

What you send is merged into the stored set. Each value says how the platform established the attestation and replaces the stored value whole, while keys you omit are untouched. To withdraw one, send its key with `null`:

```json
{
  "policy_attestations": {
    "efs_edc_20261119": null
  }
}
```